**Our lab wants to lean on the nextflow-development skill for routine analysis. Can we treat it as production-ready out of the box?**

Not without validating it first. The disclaimer of the nextflow-development skill, in the bio-research plugin of Anthropic's knowledge-work-plugins repository, says that it is intended for educational and research purposes. It adds that the skill "should not be considered production-ready without appropriate validation for your specific use case." Two responsibilities stay with your lab as the users: making sure that your computing environment meets the requirements of the nf-core pipeline you run, and verifying the analysis results.